**Q: My company is moving to Claude Enterprise and everyone keeps saying "connectors." Is that just a fancier way to upload files?**

It replaces uploading for many tasks. A connector gives Claude access to another application, for example your drive, your wiki or your ticket tracker, so a member can bring live work context into a conversation. Instead of pasting a wiki page or attaching an exported file, the member lets Claude reach the system where that material lives. Connectors are built on MCP, an open standard. The reach they give Claude is both their value and their risk, which is why Claude Enterprise controls connector access at three separate gates: the organization, the group's role and the individual member.